A research engineer named Obinna has a long list of workflow runs in Claude Code, and one of them needs to stop. He prefers the keyboard, has rebound his list navigation keys, and does not want to step through the list one row at a time.

Claude Code 2.1.281 improved the `/workflows` and `/mcp` lists so that they behave like other lists. They page with PgUp/PgDn and Home/End, and they accept j/k and the mouse. Their arrows follow rebinds of `select:previous` and `select:next`, so Obinna's custom bindings apply. To halt the run, he opens `/workflows`, moves the pointer onto it, and presses `x`, which stops the run the pointer is on.